**How do I get started on a benchmark for my own work with Claude? Do I have to write all the items myself?**

Claude can write the first draft. Open a chat where Claude already knows your work (in Claude Academy's beta course "AI Fluency for Scientists," that's your course chat) and ask for five items:

```
Based on what you know about my work, draft a five-item benchmark that would show whether AI is getting better at the things I care about. Make at least two items hard enough that you would probably fail them today.

For each item, write out a short made-up input in full, as text, and say what a passing answer looks like. Don't just describe the input, and don't rely on any file from me.
```

The last sentence rules out described inputs and any dependence on your files.